For a wine shop's pairing assistant, a Python engineer wants deployment settings to live in environment variables, with nothing about region or workspace written into the code. The `AnthropicAWS` client for Claude Platform on AWS (in beta) works that way. Created with no arguments, it reads the region from `AWS_REGION` and the workspace ID from `ANTHROPIC_AWS_WORKSPACE_ID`.

```python
from anthropic import AnthropicAWS

client = AnthropicAWS()

message = client.messages.create(
    model="claude-opus-5-6",
    max_tokens=1024,
    messages=[{"role": "user", "content": "Hello!"}],
)
print(message)
```

The client fails with an error if it finds no workspace ID, or if it needs a region and finds none. One check comes before running this code: an organization with a Zero Data Retention (ZDR) arrangement should confirm that the arrangement applies to Claude Opus 5.6 before calling that model.